**Can we stop people on our agency network from signing in to Claude for Government with another agency's account?**

Yes. The feature is called tenant restrictions, and it is meant for the IT and network administrators who run your outbound web proxy or secure web gateway. A tenant is an agency's own deployment of Claude for Government. Your proxy attaches a header, `Anthropic-Allowed-Tenant-Ids`, to each outbound request, naming the tenants you approve. Claude for Government then turns away any request whose user authenticates as a tenant missing from that list. The limit covers only traffic that actually goes through your proxy.